An application can store every message of a long agent session exactly as it happened while Claude works from a trimmed context. That is possible because the trimming takes place on the API side, ahead of the prompt reaching the model, so the stored history needs neither deletions nor syncing. The Claude API feature that behaves this way is server-side context editing, currently in beta behind the `context-management-2025-06-27` header.